**How do Desktop scheduled tasks in Claude Code behave?**

*Need a recurring task that reads local files. Don't want to keep a session open. Options?*

Use a Desktop scheduled task. It runs on your machine, can access local files, needs no open session, and persists across restarts. The condition is that your machine has to be on.

For MCP servers, a Desktop task uses config files and connectors. Permission prompts are configurable per task.

The shortest interval depends on how the task is set up. When Claude sets the schedule, the minimum is 1 minute. In the forms, the minimum is 1 hour.

The other two scheduling options each miss one of your requirements: `/loop` needs an open session, and cloud scheduled tasks can't reach local files.